Hana taught high school chemistry for a decade before she shipped a working lab-report grader without a coding background. Within weeks she saw similar products appear and wondered what would keep hers distinct.

Anthropic describes this problem as its reason for creating Claude Startups, its program for founders building on Claude. In its October 6, 2026 announcement, Anthropic argues that when anyone can build quickly, it becomes harder to know what will set a product apart, particularly because the models underneath keep improving. Founders also face the costs of getting started, and the right tools are hard to find and set up fast. Anthropic's proposed remedy is a close partnership. It says time with the people building the models can help founders learn where models are heading, decide where to differentiate, and work through these challenges early.